**Seeing a trend without leaving the terminal**

Tomás runs growth for a small app and works in Claude Code on a MacBook with a Max plan. He pulls weekly sign-up metrics through an MCP (Model Context Protocol) server, then pastes the numbers into a spreadsheet just to see the shape of the curve.

A built-in mod named easel covers this. Claude Code 2.1.330 (November 20, 2026) added easel, which draws charts in two cases: when the user asks for one, and automatically under metrics results from MCP. Tomás can simply ask for a chart of the sign-ups.

The release made easel available on Pro and Max plans and, where available, on Team and Enterprise plans, on macOS and Linux. Anyone who finds the automatic charts distracting can turn them off in `/config`.